**Sending a bearer token to a hosted, streaming MCP server**

To connect a Claude Code plugin to a hosted Model Context Protocol (MCP) server that streams over HTTP and expects a token, the configuration gives the server's URL and places the token in an optional `headers` object:

```json
{
  "service": {
    "type": "sse",
    "url": "https://mcp.example.com/sse",
    "headers": {
      "Authorization": "Bearer ${API_TOKEN}"
    }
  }
}
```

Other custom headers, for instance `"X-Client-ID": "${CLIENT_ID}"`, go in the same object. The value `"sse"` selects the Server-Sent Events server type described in the plugin-dev plugin's mcp-integration reference.